Claude's in-line visualization feature, announced by Anthropic on March 12, 2026, was described as one that "will be on by default." A visual can come about in two ways. Claude may decide on its own when to build one, or the user may ask directly, with a query like "draw this as a diagram" or "visualize how this might change over time."